**`chown -h` and `chown -R` for Claude Code's install directories**

Two `sudo chown` commands give your user ownership of the locations the Claude Code install needs on macOS and Linux. The one with `-h` covers `~/.local/bin` and the parent directories. The one with `-R` covers the install directories together with their contents. A `sudo mkdir -p` comes before both:

```bash
sudo mkdir -p ~/.claude/downloads ~/.local/bin ~/.local/share/claude ~/.local/state/claude ~/.cache/claude
sudo chown -h $(whoami) ~/.claude ~/.local ~/.local/bin ~/.local/share ~/.local/state ~/.cache
sudo chown -R $(whoami) ~/.claude/downloads ~/.local/share/claude ~/.local/state/claude ~/.cache/claude
```

Use them when a directory isn't writable or the install error names a path inside one, then repeat the install command.